How an app keeps track of a running Claude agent depends on the product it is built on. With the Messages API, it can turn on the beta display setting for progress updates (Claude's notes between tool calls) by setting `thinking.display` to `"updates"` and sending the `thinking-display-updates-2026-08-18` beta. With Managed Agents, there is nowhere to put that value, since an agent lacks a `thinking` field altogether. The mechanism for following progress in Managed Agents is session events.